**My manager wants a rough timeline. How long do the different Zoom video options take to build?**

The Zoom plugin's pre-built video UI guide, in Anthropic's knowledge-work-plugins repository, gives estimates for three approaches. The Zoom Video SDK UI Toolkit is the quickest at 1-3 days, rated low effort because it is a drop-in solution. The Meeting SDK, which embeds Zoom Meetings, is estimated at 3-5 days and medium effort. The raw Video SDK takes the longest, 2-4 weeks, and is rated high effort since your team builds all of the UI. These figures are the guide's own estimates of development time.